**Q: My company runs HR and payroll on Paycor, and a coworker said there's now a way to use Paycor's assistant from Claude. What is it, and what's it supposed to do?**

Your coworker most likely means Paycor WISE Assistant, a plugin listed in the Claude plugin marketplace on claude.com. WISE Assistant is Paycor's AI-powered assistant, and the plugin brings it into Claude.

The marketplace listing describes three things that the assistant helps users do. It helps them complete common Paycor workflow tasks, it helps them find workforce insights, and it answers HR and payroll questions. That description comes from the plugin's own listing, which also has an "Add to Claude" link.